**Q: I've just been made the admin for our company's Claude organization and I'm still finding my way around. Who decides which artifact templates our people work with? Is that up to me?**

Yes, that decision sits with you. Admins of a Claude organization choose which artifact templates their organization uses. Anthropic announced this control together with the news that Claude Docs, Claude Slides, and Claude Design had left beta and were available on every plan, including Free. You have a second artifact-related decision as well, announced at the same time: people in your organization can share with outsiders only if their admin allows it.